**When a tool description is held to 4,096 characters**

Suppose tool search, the Claude Code feature that defers tool definitions until needed, is turned off. Or suppose a Model Context Protocol (MCP) tool is marked to load upfront, or its whole server is exempt from deferral. In each of these cases the tool isn't deferred, so it loads upfront. Its description is then cut at the shorter limit, whose default is 4,096 characters in v2.1.296 and later.